A token can end up in an agent's session history if the MCP server that received it puts it in a tool result. The MCP server may equally use the token itself or hand it onward. For this reason, an operator of self-hosted Claude Managed Agents should list an MCP server for workload authorization grants, the beta feature that gets per-agent OAuth tokens, only when its operator is trusted.